Managed Agents tracing with OpenTelemetry has two halves. Anthropic SDK tracing, where the SDK emits spans inside your application, handles the requests that your own code sends. API tracing handles the session and whatever work the agent performs during it. The SDK half is listed as available for Managed Agents, with all models, on the Claude API, Claude Platform on AWS, and Claude Models on Google Cloud (Anthropic managed). Turning on one kind does not replace the other, since each covers a different part of the activity.